**Reviewing a teammate's Okta setup for Claude API Workload Identity Federation. The custom authorization server has the audience and a scope. Anything missing before I approve?**

Check for an access policy. Defining a scope such as `anthropic.access` is one step, and permitting your service app to ask for it is another. The custom authorization server needs an access policy with at least one rule that allows the service application to request that scope.

So the server configuration has three required parts: the audience `https://api.anthropic.com`, at least one scope the app can request, and the access policy with its rule. Custom claims are optional. These settings govern the JWT that the workload obtains through the `client_credentials` grant and then exchanges with Anthropic for a short-lived access token.